Claude Platform on AWS puts control of telemetry destinations (the OTLP endpoints that receive OpenTelemetry spans) in your IAM policy. The policy governs who manages destinations, and also who adds a workspace to a destination or removes it, since the Console on this platform has no Workspace Admin role. Admin API calls are signed with AWS credentials and sent to `https://aws-external-anthropic.{region}.api.aws`. A call may include only workspaces that belong to your AWS account and are in the Region it is sent to.